Rust 1.94.1 is the minimum version for Anthropic's beta Rust SDK for the Claude API, which also requires a C compiler. When either the installed toolchain or the `rust-version` declared by the project is too old, `cargo add anthropic` selects a 0.0.x release. Those releases are a community crate with another interface, not the official SDK, which starts at 0.1.0. The fix has three steps in order: remove the crate, update the toolchain or `rust-version`, and add the crate again.

```bash
cargo remove anthropic
# update the toolchain or the project's rust-version
cargo add anthropic
```